**Briefing: what the claude-code-action bug template collects**

The GitHub repository anthropics/claude-code-action holds Claude Code Action, which brings Claude Code to pull requests and issues. Its template for reporting bugs, `.github/ISSUE_TEMPLATE/bug_report.md`, opens with this front matter, the block of settings at the top of the file:

```yaml
---
name: Bug report
about: Create a report to help us improve
title: ""
labels: bug
assignees: ""
---
```

These settings name the template "Bug report" and attach the `bug` label, while the title and assignees are left empty.

Most of the body asks for an account of the failure. The reporter describes the bug, gives steps to reproduce it and states the behavior that was expected. Screenshots are requested only if applicable, and a final heading takes any other context about the problem.

Two headings concern the reporter's own setup. The first, "Workflow yml file", reads: "If it's not sensitive, consider including a paste of your full Claude workflow.yml file." Sharing the file is therefore a suggestion, it refers to the whole file, and it holds only when the contents are not sensitive.

The second, "API Provider", offers three options. Anthropic First-Party API is the one labeled as the default, and AWS Bedrock and GCP Vertex are the other two. The repository's README names a longer list of supported authentication methods: Anthropic direct API (API key or workload identity federation), Amazon Bedrock, Google Vertex AI and Microsoft Foundry. Microsoft Foundry has no matching option among the template's three.